**Status `401`: a checklist for Linked billing credentials**

Status `401` from `GET /v1/user_profiles/{id}` (the status check) or `POST /v1/user_profiles/{id}/unlink` (the unlink endpoint) points at the credential. Both calls belong to Linked billing in Claude Platform OAuth, a Beta Service whose behavior can change. Three causes are possible, and they're the same for each call:

1. The request carried no credential.
2. The credential it carried is invalid.
3. The federation rule behind the credential doesn't grant the `workspace:developer` scope.

The expected credential is an access token for your app's operator service account, obtained through Workload Identity Federation.